# Team memo: taking inventory before a model retirement

**To:** owners of services built on Claude Managed Agents (beta)
**Subject:** what to list and move before the retirement date

One of the models our agents use has a date on the Model deprecations page. Claude Managed Agents will leave our agents on that model, so every move is ours to make before the date. Please search your service for each use below and reply with what you find.

**Agents and advisors.** Note every agent that has the model as its own model or as its advisor model, the second model an agent consults.

**Agents inside other agents' lists.** For each one, name both owners, because the fix has two steps in a fixed order. The listed agent is updated first. The agent that lists it is updated afterwards so that its list references the new version.

**Long-lived sessions.** A session can't change its model once it exists. After retirement of its agent's model, each new turn fails with a `session.error` event of type `model_request_failed_error`. If your service sends new messages to old sessions, plan to create new sessions with the updated agent.

**Scheduled deployments.** Updating an agent leaves its scheduled deployments on the earlier agent version. When the model in that version is retired, the next scheduled run fails, and the deployment stops starting sessions from then on. Each deployment has to be moved to the new agent version, so list them by name with the agent version they use.

Anyone running on Amazon Bedrock should read the Claude Managed Agents for Amazon Bedrock guide first, since parts of this process don't apply there as written.